A hobbyist programmer who makes board game cards wants to build her own small tool with a custom dialog inside her design app. She asks whether the connection to Claude includes anything about the app's developer documentation.

It does. The Affinity MCP server, which connects Claude to the Affinity by Canva desktop app, has five tools related to the SDK, the software development kit. Two have documentation in their names: `list_sdk_documentation` and `read_sdk_documentation_topic`. Two refer to hints: `search_sdk_hints` and `add_sdk_hint`. The fifth is `report_sdk_issue`.

These five belong to the server's eleven tools, and the other six are script and rendering tools. Her goal matches a key capability in the Claude marketplace listing for Affinity: building new tools and workflows with custom dialogs directly in Affinity.